A vector database lets a Claude ticket classifier run similarity searches over a dataset of examples and retrieve the ones most relevant to a given query. It is useful when support requests are highly variable. Examples are the most effective way to improve classification performance, yet with very diverse tickets it can be hard to include enough of them in a single prompt.